A notification arrives about a run of a scheduled deployment, and the receiving service wants that run's record, with its `session_id` or `error.type`. In Claude Managed Agents (beta), no search through the run list is required. The `deployment_run.*` webhook event already includes the run's ID under `data.deployment_run_id`. The service sends `GET /v1/deployment_runs/{deployment_run_id}` with that value, and this single-record lookup is the GetDeploymentRun operation.